The four AI fluency skills in Claude's monthly recap are Delegation (what to hand off and what to keep), Description (the context you give Claude), Discernment (weighing what comes back), and Diligence (how you represent AI use in your work). A recap saved in the older layout shows cards under these skills until it is regenerated: up to four on the web and Claude Desktop, and up to three on iOS and Android. Each card pairs an observation from your conversations with a concrete next step, such as creating a skill or a project. The recap is for Free, Pro, Max, and Ultra plans with memory on.